Changing an existing helper in the Anthropic Ruby SDK means editing every surface it already has, which may be fewer than three because some hand-written helpers still lack one. Adding a new public helper means writing all three: the Ruby with YARD comments under `lib/`, a Sorbet `.rbi` file under `rbi/` that repeats that prose, and an RBS `.rbs` file under `sig/` that has no prose. This guidance for contributors comes from the CLAUDE.md in the anthropic-sdk-ruby repository.